**Fixing "path escapes plugin directory"**

The fix for Claude Code's "path escapes plugin directory" error, which flags a plugin component path leading outside the plugin, depends on your role and on the path. For a path the plugin declares, move the referenced file inside the plugin directory and point at it with a `./` relative path. Where the path, or a folder above it within the plugin, is a symlink leading outside, replace the symlink with a copy of its target. Anyone who installed the plugin without maintaining it should report the message to the author.